**Q: Am I right that the inventory-planner skill in Anthropic's small-business plugin counts stock that's already on its way before suggesting an order?**

Yes. The skill identifies forgetting what is already on order as the classic double-buy: two orders for the same item three weeks apart, usually placed right after a stockout scare. Its good example subtracts both on-hand and inbound units from the target, rounds the remainder up to full cases, and asks the owner to flag a wrong inbound number because it changes the order:

```
On hand 38, 160 already inbound from the 3/2 order, target 258 total.
That leaves 60 — 2 cases of 40, so 80 units. If that inbound number is
wrong tell me, it changes this.
```

The bad example ignores the inbound stock and orders 240 against the same target.